**Which kinds of Claude Code usage won't turn up in the Compliance API? I want the list before I promise coverage to my team.**

Three kinds are excluded from Anthropic's Compliance API:

1. Claude Code usage authenticated with a Claude Console Developer API key.
2. Claude Code usage run through any cloud platform.
3. Claude Code cloud sessions, meaning sessions that run on cloud infrastructure rather than on the user's machine.

The third item has an exception. When a Claude Code cloud session belongs to a project in the new projects experience, the remote session endpoints do return it. A cloud session outside such a project is not returned by those endpoints.